Priya runs the back office for an online tutoring company. Her small Node.js service listens for the moment each Zoom lesson starts, but after long quiet stretches between lessons she finds that the link to Zoom has been closed.

The `setup-zoom-websockets` skill, part of the partner-built Zoom plugin for Claude in the anthropics/knowledge-work-plugins repository, names a likely cause. A Zoom WebSocket is a persistent connection that an app opens to Zoom to receive events such as `meeting.started`. According to the skill, these connections require periodic heartbeats, and "Zoom will close idle connections." A heartbeat is a small signal sent at regular intervals so that a quiet connection stays active.

The skill's Node.js example supplies that heartbeat by calling `ws.ping()` on the open socket, `ws`, every 30 seconds. Priya's service needs to send it even when no lessons are taking place.